**Events where a prompt hook's rejection ends the turn**

For one group of Claude Code hook events, a blocking verdict finishes the turn and surfaces the explanation as a warning line. This happens when the LLM behind a prompt hook answers `ok: false`. The value of `continue` makes no difference there, since `decision: "block"` ends the turn either way. The events in this group are `UserPromptSubmit`, `UserPromptExpansion` and `PostToolBatch`.